Zero data retention (ZDR) does not generally cover Claude Managed Agents, which is in beta. The product is listed as not eligible for ZDR, with a single exception: self-hosted Managed Agents under Legacy ZDR. Sessions in Managed Agents are stateful resources, and a session's transcript persists until you delete it. Removing a transcript is therefore an action the developer takes.